**What the `/skill-doctor` report covers**

The `/skill-doctor` report in Claude Code (v2.1.252 or later) covers the skills in your session, with two exclusions: bundled skills, which Claude Code ships itself, such as `/debug` and `/code-review`, and enterprise skills. For the skills it does cover, the report flags those in the skill listing that have never been invoked and says where to turn them off. It also lists plugins that you haven't used recently.